**Q: Beyond creating ads and uploading files, what other tools does Extuitive's Lena plugin expose? I'm curious what it can look up.**

Lena's Claude marketplace listing names several more tools. Five begin with `get_meta`: `get_meta_insights`, `get_meta_actions`, `get_meta_ad_config`, `get_meta_ad_identities` and `get_meta_audience`. Four are listing tools: `list_meta_audiences`, `list_meta_objects`, `list_ad_accounts` and `list_organization_members`. The other three are `describe_creative`, `get_brand_research` and `contact_support`. Several of these names echo capabilities that the listing describes for Lena, such as reading performance live from Meta Insights, managing audiences, and checking ad identities and account setup without opening Ads Manager.